**A private key that pastes without complaint but fails on save**

No warning appears when a wrongly formatted private key is pasted into Claude Tag's custom connector form; the failure arrives at save time. Three kinds of key fail: an unconverted JWK, a non-RSA PEM key, and a passphrase-protected key. Watch for the first with identity providers like Okta, whose default export is a JWK (a JSON object). Convert it to PEM, then enter it under **Private key (PEM)** for the **OAuth 2.0 JWT bearer** credential type.